Getting to the root cause of a bug, and not stopping at its symptoms, is the aim of one stage in the debugging session that Anthropic's Engineering plugin runs. That stage also calls for hypotheses to be formed and tested and for the code path to be traced. In the plugin's `/debug` skill, published in the knowledge-work-plugins repository, this is the third of four steps, named Diagnose.